Building an activity feed for an observatory's image-processing pipeline, a developer wants one entry for everything that changes: each note the agent saves, each revision of a note, and each job picked up by the observatory's own machines. He scrolls through the list of notification types and cannot find any of them.

They are not there to find. Three kinds of object in Claude Managed Agents emit no webhook events at all: individual memories, memory versions, and an environment's self-hosted work items. Webhooks cover the containing resources. A memory store emits `memory_store.created`, `memory_store.archived` and `memory_store.deleted`, and an environment emits `environment.created`, `environment.updated`, `environment.archived` and `environment.deleted`. Even deleting a store, which cascades to its memories and versions, produces no per-memory events. For the notes and their revisions, the feed can poll the memory-versions endpoints.